Claude Tag is Claude working inside a Slack workspace, where you hand it a task by writing a message and it carries the task out in that thread. Once it has a task, it draws on three kinds of material. It reads the thread it was tagged in, it can search the public channels of the workspace, and it can use whatever outside Slack the admin has connected. That last part varies, because access beyond Slack depends on what the admin set up.